Two months before a Model Context Protocol (MCP) specification release, a contributor named Diego has two changes in mind. One rewords an ambiguous sentence in a feature that is already part of the release. The other adds a capability nobody has proposed before. He wants to know which one can still get in.

The release is between soft freeze, 2.5 months before release, and hard freeze, 1 month before release. Soft freeze fixes the release scope. From then until hard freeze, only bug fixes, polish and clarifications within that frozen scope can be merged.

Diego's rewording is a clarification inside the scope, so it is the kind of change that is eligible for merging. His new capability is not: new features and substantial redesigns move to a later cycle.